An operator reviewing a tracing setup on Claude Platform may bring a list of checks: how workspaces are selected, how `traceparent` is propagated, which rules and limits govern delivery, and which delivery errors can occur. Every item on that list concerns OpenTelemetry API tracing, and a single page, `https://platform.claude.com/docs/en/manage-claude/opentelemetry/api.md`, addresses them all.